An error handler for tool-generated files and artifacts in Anthropic's Compliance API needs a single recovery path, although the 404 text varies with the endpoint, the form of the ID and the missing item. It may see `File content not found` or `Generated file content not found` when fetching content, `Generated file not found` when fetching metadata, `Chat conversation not found` or `File not found` from both generated-file endpoints, and `Artifact version not found` from both artifact endpoints. In all cases it should find the chat that the ID came from by calling Get chat messages.